A cookbook editor has a long-running Claude workspace for a manuscript and would like to try having Claude run the remaining chapters as parallel threads. He is nervous about being stuck if he dislikes the result, so he considers rebuilding everything by hand as a test.

Upgrading his classic project to the new version of Claude projects, in public beta on Team and Enterprise plans, gives him a way back. Upgrading is optional and happens one project at a time, so his other projects are unaffected. The original is archived and can be restored.

Two limits apply. Work done in the new project doesn't move back to the restored original, and tasks that ran in Claude Desktop stay on that computer after an upgrade.